**Platform-stated details come back complete, with nulls for gaps**

When a platform registers an end customer through the Claude API's beta `POST /v1/user_profiles` and sends only a country, the response still lists `account_status`, `country`, `email_hash`, `entity_type`, `name_hash`, `onboarded_at` and `reference_id`. The six that were not supplied read `null` instead of disappearing. These values are the platform's own statements about the entity, unverified by Anthropic. They sit together in the `external_user_details` object of the `BetaUserProfile`, which is returned except under the legacy beta headers `user-profiles-2026-03-24` and `user-profiles-2026-08-18`.